`RTMS_EVENTS` and `RTMS_STOP_EVENTS` are two constants defined in the `@zoom/rtms` SDK Quickstart of the partner-built Zoom plugin for Claude. Together they list the webhook event names that cover all Zoom RTMS products. The first array holds the three start events and the second holds the three stop events, with one `meeting.`, one `webinar.` and one `session.` event in each.

```javascript
// These constants cover all RTMS products
const RTMS_EVENTS = ["meeting.rtms_started", "webinar.rtms_started", "session.rtms_started"];
const RTMS_STOP_EVENTS = ["meeting.rtms_stopped", "webinar.rtms_stopped", "session.rtms_stopped"];
```